The marketing director wants a dashboard tool and keeps asking legal one thing: can she sign? The stakeholder-summary skill in the commercial-legal plugin of Anthropic's claude-for-legal repository gives Claude a template built to answer that. After the work-product header, a title line names the counterparty and agreement type and gives one of three verdicts:

```markdown
**[Counterparty] [Agreement type]** — [READY TO SIGN | NEEDS CHANGES | BLOCKED]
```

One paragraph then says what the agreement does in business terms, such as "this is the contract for the dashboard tool the marketing team wants." A second paragraph gives the catch, meaning the thing that would surprise her later if nobody mentioned it now. A "What you need to do" checklist follows, and an "Approval" line names who is approving and the expected timing.